A spelling game reached 80% completion within hours after an engineer described what he needed to Claude. He had built a similar game years before, and coding the new one from scratch would have taken weeks. Anthropic's case study presents the episode as an example of faster development, as recounted by Tim Novikoff about an engineer at Super Teacher, the AI tutoring platform for elementary schools that Novikoff founded.